**Comparison: breakout room access in Zoom's Web and iOS SDKs**

Both the Zoom Web SDK and the Zoom iOS SDK have full support for breakout rooms, the smaller groups a host can divide a meeting into. That rating comes from the Breakout Rooms reference in the Zoom plugin for Claude, in Anthropic's knowledge-work-plugins repository. The two SDKs differ in how code reaches the feature.

| | Web SDK | iOS SDK |
|---|---|---|
| Support level | Full | Full |
| Note in the reference | Complete API | Creator + Admin helpers |
| Starting point | `ZoomMtg.BreakoutRoom` | `MobileRTCMeetingService` |

**Web.** Operations are methods of `ZoomMtg.BreakoutRoom`. For example, `broadcast` sends a message whose text is passed as `message`, and `closeBreakoutRooms` closes the rooms. Status checks sit in the same place: `getCurrentBreakoutRoom` returns the current user's `roomId`, `name` and `attendeeStatus` in `response.result`. That status is 1 (UNASSIGNED) for a user with no room assignment, 2 (ASSIGNED_NOT_JOIN) for one who is assigned but hasn't joined yet, and 3 (IN_BO) for one currently inside a breakout room.

**iOS.** An app imports `<MobileRTC/MobileRTC.h>` and gets the meeting service with `[[MobileRTC sharedRTC] getMeetingService]`. From that service it requests one helper per job. Room creation belongs to `MobileRTCBOCreator`, returned by `getCreatorHelper`, while room management belongs to `MobileRTCBOAdmin`, returned by `getAdminHelper`.

**Other platforms.** Android resembles iOS, with full support through Creator and Admin helpers. Windows and macOS are also fully supported, but through a Controller interface. Linux has limited support and provides basic functionality only.